**How often to nudge Claude Sonnet 5.5 during tool use**

An agent harness that repeats an operator note after each tool result can work against itself on Claude Sonnet 5.5, which may take instructions and reminders arriving after every result for a prompt injection and ignore them. Send such notes less often on that model. When one is sent, it belongs after the user message holding the `tool_result` blocks. The Claude API feature for a one-turn note is the turn-scoped system message, set with `clear_at: "next_user_message"` and the beta header `mid-conversation-system-clear-at-2026-08-21`.